**Where to send a Messages API request through a Google Cloud project**

A developer who wants to reach the Messages API on Claude Models on Google Cloud (Anthropic managed) builds the address from two parts. The last part is the usual Claude API path, `/v1/messages`. Before it comes a prefix on `claude.googleapis.com` that carries the project ID, the location `global` and the workspace ID, and ends in `/invoke`. For project `my-project-id` and workspace `wrkspc_01AbCdEf23GhIj`, the full address is:

```text
https://claude.googleapis.com/v1/projects/my-project-id/locations/global/workspaces/wrkspc_01AbCdEf23GhIj/invoke/v1/messages
```

Everything up to and including `/invoke` is the workspace-scoped base URL.